**Architecture decision record: the scheduled transparency log check**

**Context.** Our organization has Access Transparency enabled, so Anthropic keeps a transparency log (beta) of its events, readable through the Compliance API. A checkpoint is a signed commitment to all entries so far. We are building a job that verifies the log.

**Decision 1: run hourly.** Daily is the minimum recommended cadence, and hourly is reasonable.

**Decision 2: persist the last verified checkpoint.** It goes to durable storage after each successful run. A job that forgets it can say the log is consistent now, but cannot say it has stayed so since we began monitoring.

**Decision 3: call the proof endpoints and check their answers.** `GET /consistency` supplies a proof from our saved checkpoint to the latest one, and `GET /inclusion` supplies a proof for a single event. We verify the returned hashes against a signed checkpoint, so we place no trust in either endpoint. Computing the same proofs from hash tiles remains available as an alternative.

**Decision 4: tolerate the log running ahead of the feed.** Events reach the Activity Feed within 2 business days of the access. Each is appended to the log once eligible to be served, never sooner, and just before the feed shows it. A brief lead raises no alert.

**Decision 5: classify failures.** Every endpoint, text or binary, reports errors in the standard Compliance API JSON envelope. On `429` the job honors `retry-after`, since these calls share the Compliance API's rate limit per parent organization. On `503` the log is temporarily unavailable and the job backs off. A `400` points to the request or the setup: an unknown query parameter, an invalid parameter value, or a key covering a whole parent organization whose Compliance API is off while ours is on.